**Seeing a plugin's marketplace in usage data**

A value such as `serena@claude-plugins-official` tells the reader of a usage report two things at once: the plugin and its marketplace. The Claude API provides this combined form when it is known and sends null when it is not, so a report cannot count on having it for every row. In the Get Plugin Usage response (`/v1/organizations/analytics/plugins`), the combined value is `qualified_plugin_name`, and the plugin's name without the marketplace is `plugin_name`.